**Q: Is an auth token mandatory for Claude's MCP connector? Which fields really are?**

A: The token is optional. The MCP connector (beta flag `mcp-client-2025-11-20`), which lets Claude call tools on a remote MCP server from the Messages API, requires two request parameters as a pair.

The first is `mcp_servers`, an array in which each item defines one connection:

```json
[{"type": "url", "url": "<server URL>", "name": "<server-name>", "authorization_token": "<optional>"}]
```

The second is `tools`, which has to contain an `mcp_toolset` entry that points to the server by its name:

```json
[{"type": "mcp_toolset", "mcp_server_name": "<server-name>"}]
```

You can leave out `authorization_token`, but you can't leave out either parameter. A request that defines a server and has no toolset entry for it is rejected as a validation error.